The `omitzero` semantics of `encoding/json` in Go 1.24+ govern request fields in the Anthropic Go SDK, and they produce three outcomes for a zero value in the body or query. Required primitives such as `int64` or `string`, and required `time.Time`, are tagged `api:"required"` without `omitzero` and are sent. A `param.Opt[T]` field is tagged `omitzero` and is sent only if set, as in `anthropic.Int(0)`. Maps, slices, string enums such as `Model`, and structs other than `time.Time` also carry `omitzero` and are left out, even when required.